Oluwaseun, a junior developer at a construction firm on Claude Enterprise, is asked to script the removal of a Plugin that colleagues call "the estimate checker." He is unsure what to put at the end of the URL.

The Plugins API's Delete Plugin endpoint, `DELETE /v1/organizations/plugins/{plugin_id}`, takes a single path parameter, `plugin_id`. It is a string holding the Plugin's ID, and that ID carries the prefix `plugin_`. An ID looks like `plugin_01JyHfbRkZvD1gW7oTqXc3Ne`, which makes the full path:

```
/v1/organizations/plugins/plugin_01JyHfbRkZvD1gW7oTqXc3Ne
```

So the URL needs the estimate checker's ID. Since the call permanently deletes the Plugin and every version it holds, Oluwaseun should verify that the value starts with `plugin_` and belongs to the right Plugin before sending it.